The wiki built by the knowledge-wiki quickstart in anthropics/claude-quickstarts is designed for agentic retrieval that keeps its sources and its conflicts. Every fact carries provenance, meaning a record of where it came from. When two documents disagree, the wiki leaves the disagreement standing as a conflict, and a figure that has been superseded stays marked as superseded. The README justifies the design by pointing out that agents searching documents start every question from scratch, and that facts lying between documents aren't in any single passage.